**Half of the expected answer counts as false**

Naming one method when the reference answer lists two earned a false verdict, and omitting RLHF (reinforcement learning from human feedback) where the reference treated it as key had the same outcome. An answer could be described as "partially correct" in the written explanation and still be scored as wrong, because a critical element was missing. This was the grading behavior of the LLM judge, Claude 3.5 Sonnet, in the end-to-end evaluation recorded in the Claude Cookbook's RAG (Retrieval Augmented Generation) guide from July 2, 2024.